# Exercise: Predict the Response from Claude Opus 5.6

Each case ran correctly on Claude Opus 5.5. Decide whether Claude Opus 5.6 returns an error, then read the answer.

**Case 1.** An organization without 30-day data retention, and not eligible to use the model with zero data retention (ZDR), sends a request.

*Answer:* It fails. The Claude API returns a 400 error. Claude Models on Google Cloud (Google managed) returns a 403 error until data sharing is turned on. Users of Legacy ZDR or a cloud platform should check before switching whether retention must be enabled.

**Case 2.** A Go batch job sends the `output-300k-2026-03-24` beta header with `MaxTokens` above the standard limit.

*Answer:* It fails. The header raises the batch output limit on Claude Opus 5.5 but does nothing on Claude Opus 5.6. The value (`max_tokens` in the API, `maxTokens` in Java and PHP, `MaxTokens` in C# too) has to stay within the standard limit.

**Case 3.** Context editing (beta) clears old tool results during an agent run.

*Answer:* No error appears. Claude Opus 5.6 gets no advance warning, unlike Claude Opus 5.5, so verify that the agent saves needed results in time.

**Case 4.** An agent offers both server tools and client tools.

*Answer:* The API raises no error, but Claude Opus 5.6 calls both kinds in a single response more often, so the tool loop needs checking.

Cases 1 and 2 are breaking changes, most of which surface as errors. Cases 3 and 4 are behavior differences, which can affect an application silently. That group also includes effort, thinking summaries, model switches, accounts, compaction and working style.